A Zoom RTMS client that wants both audio and transcript uses the number 9, and one that wants audio and video uses 3. These numbers come from a bitwise OR of the individual media flags, where audio is 1, video is 2 and transcript is 8:

```
1 | 8 = 9
1 | 2 = 3
```

Every kind of media at once is expressed by the single value `32`, named `ALL`. The Zoom plugin's `rtms` skill in anthropics/knowledge-work-plugins lists these three as the common combinations of the `MEDIA_DATA_TYPE` enum.